Having just launched an online shop for handmade ceramics, a founder wants to see how her site compares in search with similar sellers, but she does not know who her real rivals are. She can leave that input blank. Competitors are an optional input in the `/seo-audit` skill of Anthropic's Marketing plugin, published in the anthropics/knowledge-work-plugins repository. When the user names no competitors and the chosen audit type requires competitor data, the skill tells Claude to use web search to identify 2-3 likely competitors based on the user's domain and keyword space. Both conditions matter: the search for rivals applies when none were given and the audit needs them. If she later learns which shops she competes with, she can provide those domains or companies directly as the competitors to compare against.